**Q: Minimum arguments for `anthropic_external_key`?**

Just one: `provider_config`. In the Anthropic Terraform provider, this is the only required argument of the `anthropic_external_key` resource, which manages an organization's CMEK external key config. It holds the KMS provider identity and auth coordinates, and it has three optional nested attributes, `aws`, `azure` and `gcp`, one for each cloud provider.

Three further top-level arguments are optional. `display_name` is a human-friendly display name, `geo` is the data residency geo (only `"us"` is supported), and `user_profile_id` binds the key to a user profile representing one of your customers. Omit `user_profile_id` only for your organization's own key, never for a customer's.